Printing a changelog for a Claude Enterprise plugin, most recent upload at the top, needs neither sorting nor page handling. The Plugins API already orders versions by `created_at` descending, beginning with the one identified by `latest_version_id`, and the Anthropic Python SDK requests additional pages during iteration.

```python
client = anthropic.Anthropic()

versions = client.organization.plugins.versions.list(
    "plugin_01Hq3vX8kZcN2mB7pR4tY9wL", limit=50
)
for version in versions:
    print(version.id, version.release_notes)
```

The method doing this is `client.organization.plugins.versions.list`, whose `limit` accepts 1 to 1,000 and which requires the `read:plugins` scope.